`buckets` is an optional map inside `storage` when `type` is `"enabled"` in the Claude API's beta Update Google-Managed Project Data Controls endpoint. That form turns the customer-owned storage control on or changes its buckets while it is on. Keys are region codes such as `us` or `eu`. An object with `project_number` and `bucket_name` sets a region's bucket, `null` removes it, and an omitted region keeps its bucket. One bucket serves one region only, and at least one region needs a bucket while the control is on.

```json
{
  "storage": {
    "type": "enabled",
    "buckets": {
      "us": { "project_number": "123456789012", "bucket_name": "my-us-bucket" }
    }
  }
}
```